# How to Render Local and Remote Video with the Zoom Video SDK Canvas API

A Win32 C++ app built on the Zoom Video SDK for Windows can leave drawing to the SDK. The Zoom plugin's UI Integration Guide assigns the Canvas API, in which the SDK renders, to Win32. WinForms apps use the Raw Data Pipe and render video themselves, and WPF apps use the Raw Data Pipe plus `BitmapSource`, so the steps below belong to the Win32 path.

Both steps are methods of the guide's native `ZoomSDKManager` class, whose `m_pZoomSDK` member is an `IZoomVideoSDK*`. Each method takes an `HWND`, the handle of the window that will show the video.

**Step 1: show the self-view.** Obtain the video helper from `getVideoHelper()`, call `startVideoCanvasPreview(hwnd)`, and compare the result with `ZoomVideoSDKErrors_Success`.

```cpp
bool ZoomSDKManager::StartVideoPreview(HWND hwnd) {
    IZoomVideoSDKVideoHelper* videoHelper = m_pZoomSDK->getVideoHelper();
    ZoomVideoSDKErrors ret = videoHelper->startVideoCanvasPreview(hwnd);
    return ret == ZoomVideoSDKErrors_Success;
}
```

**Step 2: show the other participants.** Fetch the session with `getSessionInfo()` and its list of remote users with `getRemoteUsers()`. Walk the list using `GetCount()` and `GetItem(i)`, take each user's canvas with `GetVideoCanvas()`, and subscribe that canvas to the window.

```cpp
bool ZoomSDKManager::SubscribeRemoteVideo(HWND hwnd, const std::string& userId) {
    IZoomVideoSDKSession* session = m_pZoomSDK->getSessionInfo();
    IVideoSDKVector<IZoomVideoSDKUser*>* userList = session->getRemoteUsers();

    for (int i = 0; i < userList->GetCount(); i++) {
        IZoomVideoSDKUser* user = userList->GetItem(i);
        IZoomVideoSDKCanvas* canvas = user->GetVideoCanvas();
        canvas->subscribeWithView(hwnd, ZoomVideoSDKVideoAspect_Original, ZoomVideoSDKResolution_Auto);
    }
    return true;
}
```

The three arguments to `subscribeWithView` are the target window, the aspect setting `ZoomVideoSDKVideoAspect_Original` and the resolution setting `ZoomVideoSDKResolution_Auto`. In both steps the SDK renders directly to the window handle that it is given.